Three people want their name on a page where outsiders can see the tools they've built with Claude: an independent consultant in Denver, a staff analyst on her employer's Team plan, and a bookkeeper in Berlin.

The answer depends on plan and region. On Claude's Ultra plan, a user can claim a username and make their profile public, so the consultant can do both if he's on Ultra. He should pick a username he likes, because it can't be changed later.

The analyst can't go public from her work account, since Team and Enterprise profiles can't be made public. She can still share with her company through its Explore page, where coworkers find shared work.

For the bookkeeper, public profiles aren't available in the EU and UK, and neither is the public Explore page. With an Ultra plan she can still claim a username.